**If I remember properly, Zoom Revenue Accelerator lists, adds and removes a team's managers all on one URL. Do I have that right?**

You do. The path is `/zra/team/{teamId}/team_managers`, and the HTTP method selects the action. The Revenue Accelerator API reference in the partner-built Zoom plugin (anthropics/knowledge-work-plugins) lists three operations on it:

```
GET    /zra/team/{teamId}/team_managers   ListTeamManagers
POST   /zra/team/{teamId}/team_managers   AssignTeamManagers
DELETE /zra/team/{teamId}/team_managers   UnassignTeamManagers
```

GET lists the managers of the team identified by `{teamId}`, POST assigns managers, and DELETE unassigns them. The reference uses the verbs "assign" and "unassign" in both the summaries and the operation IDs. All three belong to the Teams tag, and none is marked deprecated.